Kwame administers cloud infrastructure for a media firm that uses Claude through Google Cloud. He signs in with `gcloud` and has a project and a workspace ID, and now he needs to shelve an agent job that an editorial team has stopped using.

On Google Cloud (Anthropic managed), he archives the job's Claude Managed Agents deployment, a beta feature that represents a configured instance of an agent, through `claude.googleapis.com`:

```bash
curl https://claude.googleapis.com/v1/projects/$ANTHROPIC_GOOGLE_CLOUD_PROJECT/locations/global/workspaces/$ANTHROPIC_GOOGLE_CLOUD_WORKSPACE_ID/invoke/v1/deployments/$DEPLOYMENT_ID/archive \
    -X POST \
    -H 'Content-Length: 0' \
    -H 'anthropic-version: 2026-10-21' \
    -H 'anthropic-beta: managed-agents-2026-04-01' \
    -H "Authorization: Bearer $(gcloud auth application-default print-access-token)"
```

Both the project and the workspace ID sit in the URL path, ahead of `/invoke/v1/deployments/$DEPLOYMENT_ID/archive`, with the location set to `global`. The bearer token comes from `gcloud auth application-default print-access-token`, and the POST has no body.